A product manager at a meal-kit company has collected a dozen ideas for getting more visitors to finish signing up, and her developers have time for only a few. She needs an order of work that rests on what the site's behavior data supports, not on who argued loudest. Automations.app's Microsoft Clarity Skills plugin, listed in the Claude marketplace, includes a skill named clarity-cro-prioritization for this purpose. CRO refers to conversion optimization.

As the listing describes it, the skill turns aggregate behavioral clues from Clarity into an evidence-ranked conversion optimization backlog. The input is aggregate behavior, described as clues. The output is a backlog, a list of work items, whose ranking follows the evidence. That ranking gives the product manager a basis for choosing which signup changes her developers take on first.